One blockchain transaction in the TRES ledger can contain several sub-transactions, and only one is matched to an invoice or bill. Gas and internal transfers are passed over, and the preferred candidate is a movement between the user's wallet and an external counterparty. A multi-leg swap can leave several candidates, in which case the choice goes to the user. These selection instructions belong to Branch A, the transaction-hash path, of the `tres-invoice-bill-matching` skill in the TRES Finance plugin for Claude Code.